**Reading nested Notion content and appending more**

Nested content in Notion is read one level at a time: each listing shows direct children alone, so any block with `has_children: true` needs its own follow-up call. A listing is paged with `start_cursor` and a `page_size` of up to 100. Appending has a ceiling of 100 blocks as well, adds them to the end, and takes `{children: [...], after?: "BLOCK_ID"}`, in which `after` is optional. The notion plugin's notion-api reference in anthropics/claude-tag-plugins puts both operations on one path: `GET /blocks/{id}/children` for listing and `PATCH /blocks/{id}/children` for appending.